Putting a name and job title beside a rep's action in Common Room costs one call per contact, so Claude looks them up only for the rows it will display. The lookup is `list_objects` with `id` and `properties: ["fullName","title"]`. The action rows themselves carry `recordId`, domain, contact email, destination, play, action type, rep and date, along with a `status` field that must be displayed because failed sends appear among the rows. This is how drill-down works in the manager-report skill of the Common Room plugin.